An operations lead at a freight company has months of nightly batch logs and wants her legacy assessment to reflect how the jobs really run, beyond how the code reads.

The `modernize-assess` command of the code-modernization plugin for Claude Code has an optional step for this, the production runtime overlay. When telemetry exists, whether an APM (application performance monitoring) MCP server, batch logs, or runtime exports the user can supply, the command tells Claude to gather p50, p95 and p99 figures for the key jobs or routes. These are the 50th, 95th and 99th percentiles. Claude is then to tag each functional domain with its wall-clock cost and its p99/p50 variance, and to include a small Runtime Profile table.

Her logs qualify as telemetry. If she had none, the instruction would be to say so in the assessment and move on.